On a train, tethered to her phone, a QA tester for a tax-calculator app tries to reach her company's Claude organization and lands on **Your current network can't access this organization**. She isn't an admin and needs to finish a test run.

The organization uses IP allowlisting (in beta), and her mobile address isn't among the permitted ranges. She has two options of her own.

The first is to reconnect from a listed network, such as the office network or the company VPN, and click **Try again**. If that button isn't shown, reloading the page does the job.

The second is to ask an admin or owner who is on a listed network to add her address. In a Claude Enterprise organization that person must be an owner or primary owner. Changes can take up to 15 minutes to apply, and mobile addresses can change without notice.